**Which links a client may open**

While reviewing a pull request for a Model Context Protocol (MCP) client, Kofi notices that it accepts any link a server sends, including plain `http://` addresses, and shows only a button labeled "Continue."

Those links come from URL mode elicitation, in which a server asks the client to direct the user to a URL in the browser. MCP proposal SEP-1036 (created 2025-07-22, status Final) sets three URL security requirements. Only HTTPS URLs are allowed. Clients must validate URLs to prevent Server-Side Request Forgery (SSRF) attacks. Clients must also clearly display the target domain to users. Kofi therefore asks for changes: reject non-HTTPS values in the `url` field, add SSRF validation, and show the domain, such as `github.com`, beside the button.

For present-day requirements, the current MCP specification takes precedence over this historical proposal.